Any third-party license, related patent, trademark, or other restriction that a contributor is personally aware of, and that is associated with any part of their contributions, is something they represent they have described in complete detail when submitting to the Anthropic Terraform project. Contributors also represent that each contribution is their own original creation. Both representations are in section 5 of the project's Individual Contributor License Agreement (CLA) v2.2, which points to section 7 for submissions on behalf of others.